**Could you sketch the opening of a prompt for an LLM that quality-checks one Claude eval case per call?**

A per-case auditor prompt takes three inputs: the case's prompt, its reference answer, and a description of how the grader decides pass/fail.

```
You are auditing a single case from an evaluation suite. Given the prompt, the reference answer, and a description of how the grader decides pass/fail, flag any of the following. Be conservative - only flag when reasonably confident.

PROMPT:
{prompt}

REFERENCE ANSWER:
{gold}

GRADER BEHAVIOUR:
{grader_description}

For each issue answer yes/no with a one-line reason if yes:
```

The list of issues follows that last line. Keep the instruction to be conservative, so the auditor flags only when reasonably confident. Each issue gets a yes or no, and each yes gets a one-line reason. Adapt the field names to your eval's schema.